The overnight automation at a community radio station is a set of shell scripts, with no SDK installed. A new agent assembles the next day's playlist log, and the station engineer wants to see which files a given run produced.

Claude Managed Agents (beta) session files can be listed without an SDK. From a terminal, the `ant` CLI does it in one line:

```
ant beta:files list --scope-id <session_id> --beta managed-agents-2026-04-01
```

Over raw HTTP, the Files API list request takes the query parameter `?scope_id=<session_id>` and needs this header:

```
anthropic-beta: managed-agents-2026-04-01
```

Both forms carry the beta value because filtering by `scope_id` requires it. The session ID should be the one returned at session creation, such as `sesn_011CZx...`, passed unchanged. The results cover files the agent wrote to `/mnt/session/outputs/` as well as the input files mounted into the session.